### Inspecting and testing telemetry destinations

*My monitoring role on Claude Platform on AWS should view telemetry destinations, see their workspaces and run the test call. I scoped everything to our workspace ARN like my other statements. What's off?*

The ARN. All four IAM actions involved are account-scoped, so a workspace ARN has no effect on them and the statement needs `Resource: "*"`. Under `/v1/organizations/telemetry_destinations`, the mapping is:

| Call | Action |
| --- | --- |
| `GET` on the base path | `ListAccountTelemetryDestinations` |
| `GET /{id}` | `GetAccountTelemetryDestination` |
| `GET /{id}/workspaces` | `ListAccountTelemetryDestinationWorkspaces` |
| `POST /{id}/test` | `TestAccountTelemetryDestination` |

The test action begins with `Test`, so `aws-external-anthropic:Get*` and `List*` wildcards don't include it. Name it explicitly.